**Three actions that device consent doesn't cover**

Mei tests links that open her travel app on a specific page. She already let Claude use the simulator, yet approval requests keep appearing.

In Claude Code Desktop's iOS Simulator pane, three actions follow the session's permission mode even on an allowed device, unless strict sandbox mode blocks them:

* Opening a URL, such as a deep link or a Safari page, because a URL can carry data off the device.
* Building the app, because `xcodebuild` runs the project's build scripts on the Mac. Checking on a build in progress doesn't prompt.
* Installing and launching the app, because Claude can run any app it names, not only the one being built.

The pane is a macOS public beta on Pro, Max, Ultra, Team, and Enterprise plans, excluding HIPAA-configured Enterprise organizations and third-party providers.